**The preserved-thinking self-test passed when I called the Claude API directly. Doesn't that cover our deployed service, which sits behind a proxy?**

It only proves the direct route. A proxy or gateway between your harness and the Claude API can strip the `anthropic-beta` header or the `block_binding` field, and a direct call never meets that layer. If either is lost, the check that ties thinking blocks to their earlier conversation may not be running for requests on that path, and measurements taken there would mean nothing. Repeat the `drop_block_probe.py` self-test through the same path that production uses, with a test key rather than live traffic. A `NOT WIRED` result there is your sign to inspect what the proxy forwards.